# Troubleshooting after the configuration change to Claude Enterprise

These entries cover problems seen once Claude Desktop has been pointed from a cloud provider to Claude Enterprise. Claude (third-party) is the app on the cloud provider.

**The migration doesn't proceed.** Look for `requireCoworkFullVmSandbox` set to `true` in the policy or profile that carries your Claude settings. Claude (third-party) ignores the key, but Claude Enterprise enforces it, restricting tasks to the VM sandbox and holding the migration until the key is removed. Remove it and don't put it back: with the key set again, users can't continue migrated tasks. Organizations that need VM-sandbox-only tasks should consult their Anthropic account team before migrating.

**A computer has no migration status file.** It may have migrated on a release before 4.16336.0. Update it while `importThirdPartyHistoryIntoOrgUUID` is still deployed, and it writes the file.

**Plugin marketplaces or folders are missing on an early-migrated computer.** For a migration that ran before 3.1623.0, updating adds the plugin marketplaces. It doesn't add folders to sessions and projects that already migrated.

**Old Code sessions vanished without notice.** If the organization has the HIPAA configuration applied, Claude Desktop silently deletes migrated chats, tasks, and Code sessions, starred or not, after more than `cleanupPeriodDays` inactive days (30 by default). A Code session's count runs from its last activity in Claude (third-party), so long-idle ones go at the first check after migration. For chats and tasks the count begins at the migration. The originals in the Claude (third-party) data remain on the computer.

**Someone wants to switch off the Claude apps gateway.** Leave it running until two conditions hold: all users have migrated, and Claude Code has stopped using the gateway on every computer.